**`get_session_messages()` in the Claude Agent SDK**

`get_session_messages(session_id, directory=...)` rebuilds the message chain of a stored session from its transcript, the JSONL file the SDK writes to disk for each conversation. It returns the user and assistant turns in order. The call is a pure file read, so no agent has to be running when you make it. This Python function is part of the session management set available from `claude-agent-sdk` v0.1.51, and it suits loading a conversation into a UI when someone clicks a session.

```python
from claude_agent_sdk import get_session_messages

messages = get_session_messages(session_id, directory="/path/to/project")
```